A data engineer writes a script that turns ledger records into a CSV for TRES Finance. Out of habit, he names the columns the way he would name variables:

```
year,month,day,time,wallet_address,third_party,network,direction,type,asset_identifier,amount,fiat_value,fiat_currency,hash,transfer_id,function_name,method_id
```

TRES rejects this header row. Writing programmatic snake_case headers (lowercase words joined by underscores) is the common mistake that the tres-upload-tx-header-validation skill in the TRES Finance plugin for Claude Code is designed to prevent. The bulk transaction upload validates against human-readable display names with spaces and title case, so his script should write this line instead:

```
Year,Month,Day,Time,Organizational Wallet,Participating Wallet,Network,Direction,Financial Action,Asset Identifier,Amount,Fiat Value,Fiat Currency,Transaction Hash,Transfer ID,Function Name,Method ID
```

Capitalizing his existing names would not be enough, since several of them, such as `wallet_address` and `third_party`, correspond to display names with different words.